**Add entry** in the Claude Console and **Add IP range** in claude.ai are the two buttons for putting addresses on an organization's IP allowlist, the beta setting that limits covered requests to listed IP ranges. After clicking the button, type one address or range, or several with commas between them, and press Enter. Finish by clicking **Save** and confirming. Claude Platform organizations work in the Claude Console, and Claude Enterprise organizations work in claude.ai.